A file that goes out empty on a retry was not rewound. On a message thread, the beta server-side conversation created by `client.beta.messages.thread` in the Anthropic Ruby SDK, any file you might retry with has to stay open and unmodified. Data coming from a pipe should be read into a string beforehand, since rewinding a pipe is impossible. Who rewinds ordinary files is decided by one setting: your code does it when the setting is off, and the thread does it when it is on. That setting is resumption.